The final outcome evaluation in a Claude Managed Agents (beta) session is the grader's last check of the agent's work against the rubric. It does not use up the session. Afterward there are two ways forward: continue the session as a conversational one, or start a new outcome. In either case the session retains the history of the outcome that came before.